**Adding, listing and deleting reservations for a Zoom Events session**

Reservations for a session in Zoom Events are added with POST, viewed with GET and removed with DELETE, always at `/zoom_events/events/{eventId}/sessions/{sessionId}/reservations`. The matching operation IDs are `AddSessionReservations`, `ListSessionReservations` and `DeleteSessionReservations`, each starting with a capital letter. The Zoom plugin for Claude places the three calls under the Sessions tag in its inventory of Zoom Events API endpoints.